Shared middleware in a fitness coaching app stamps the current time as a text line at the top of every user message. It also posts each tool's output as a separate message. The developer wants Claude to keep fetching sleep data and step counts in one go and asks whether this history is shaped correctly.

It breaks both formatting rules that keep parallel tool use working on the Claude API. First, every tool result for a turn returns in a single user message. Second, each `tool_result` block comes before any text content in that message. The corrected message merges the results and moves the timestamp to the end:

```json
{
  "role": "user",
  "content": [
    {"type": "tool_result", "tool_use_id": "toolu_01", "content": "Sleep: 7h 20m"},
    {"type": "tool_result", "tool_use_id": "toolu_02", "content": "Steps: 9,400"},
    {"type": "text", "text": "Current time: 08:15"}
  ]
}
```